**Worked example: three requests, two pauses, one container**

A Python agent on `claude-opus-5-6` runs a manual loop against the Claude API with the code execution tool, a server-side tool that runs code in a sandboxed container. The user asks for a cleaned data file and a chart. Suppose the job is long enough that the server stops twice with `stop_reason: "pause_turn"`, which means that its own sampling loop reached the iteration limit.

*Request 1.* `messages` holds the user's message. Response A comes back paused and includes a `container`. The agent stores `container.id` and adds A to the history exactly as received:

```python
messages.append({"role": "assistant", "content": response.content})
```

*Request 2.* `messages` holds the user's message and A, and the request sets `container` to the stored ID. The server picks up where it stopped. Had the ID been omitted, the resumed turn would run in a new container and the cleaned file written before the pause would be gone. Response B is also paused, and this time it has no `container` field. The agent leaves the stored ID untouched, because the rule is to send the last ID received.

*Request 3.* The agent appends B as a new assistant message, so `messages` holds the user's message, A and B. It does not overwrite A with B. Response B may begin with the result of a tool call that was made in A, and the API returns a 400 when that tool call is missing from the history. The request again carries the ID from A. Response C finishes the turn.

Any later request in this loop also sends the most recent container ID as `container`.